**If I simply tell Claude Fable 5.2 in the prompt which tool to use, is the call guaranteed?**

It isn't guaranteed, but it is the recommended route on that model. Claude Fable 5.2 returns a 400 error for forced tool use (`tool_choice` types `any` and `tool`), so keep `tool_choice` at `auto` and name the tool in a `user` message of your Messages API request:

```json
{
  "role": "user",
  "content": "What's the weather like in London? Use the get_weather tool in your response."
}
```

Here `get_weather` is a tool defined in the request's `tools`. Under `auto`, Claude might still answer without calling it. Inspect the response's `content` for a `tool_use` block, the block that carries a tool call, and have your code handle the case where none is present.